A chess-coaching app's existing harness writes results with field names of its own, and the head coach also wants a dashboard that the lite eval report does not offer. The developer needs guidance on both.

In the claude-api skill, `shared/evals/report/SCHEMA.md` covers both needs. It is the field reference when eval results land in a different shape. Writing a custom adapter is a feature of the full viewer (`build-report.mjs`), not of the lite builder.

Its part titled "Pages beyond `report.html`" governs extra pages. When a user asks for something the deliverable does not show, such as a chart, the diff on the page or a dashboard, it is built as an extra page beside the deliverable and never in place of it. The coach's dashboard therefore sits next to `report.html`. Such pages are built on request and are not offered unprompted.